**A wait call's answer stays in the last `user` message**

The wait tool belongs to async tools on the Claude Messages API. Claude calls it when it has nothing else to do or say until a slow tool's result arrives, and your application answers with a `tool_result`. That answer records how the wait ended. If you leave a response out of `messages` (for example, an empty one) and then add or replace a call's result in the last `user` message, the wait call's answer remains beside the new result. Every other block in that message also stays unchanged.